**Five required environment variables for Zoom Team Chat**

Five environment variables count as required in a credential check for Zoom Team Chat development, gathered in an array called `required`:

```javascript
const required = [
  'ZOOM_CLIENT_ID',
  'ZOOM_CLIENT_SECRET',
  'ZOOM_BOT_JID',
  'ZOOM_VERIFICATION_TOKEN',
  'ZOOM_ACCOUNT_ID'
];
```

After loading settings with `require('dotenv').config()`, the check looks up every key in `process.env` and logs a "Missing" line for any that has no value. The Zoom plugin's Team Chat troubleshooting guide, in the anthropics/knowledge-work-plugins repository, supplies this script under the name `verify-setup.js`.